Three flagged conversations are still waiting for an answer when the lead developer of a language-exchange app decides to point the app's Claude workspace at a different cloud bucket. She figures her team can reply once the move is done.

The replies come first. Her workspace uses customer-owned storage under Enterprise Frontier Safeguards (EFS, in beta), and the flagged items are Safety Cases. They appear in the bucket as `<organization ID>/review-cases/<id>.json`, and the team responds by creating `<organization ID>/review-responses/<case_id>.json`. If the workspace's bucket is changed or removed before the cases are settled, Anthropic might not read the response file.

She should respond to every open Safety Case in the workspace, wait until each one closes, and only then change or remove the bucket. Writing the response file isn't enough by itself, because the case has to close. Selecting another bucket also calls for a conversation with the Anthropic account team beforehand.